**Above-prompt actions and where they apply**

Above-prompt actions are the Claude Code keybinding actions, prefixed `abovePrompt:`, for the band above the prompt. That band is the shared strip where mods draw buttons, input fields and selects. Two of the actions, `abovePrompt:toggle` and `abovePrompt:focus`, apply in the `Chat` context, which is the main chat input area. The others apply in the context of whatever has keyboard focus in the band or in a pane.